**Q: Can Claude on iOS look up my sister's number in my address book?**

No. The Claude iOS app does not have direct access to your contacts, so Claude can't pull a phone number or email address from them. Contacts isn't among the system apps it connects with, which are Messages, Mail, Calendar, Maps, Reminders and Location Services.

Claude can still help with the message itself. Ask it to draft a text to your sister and it will show you a preview. Tap the message card to open Messages with the content pre-filled, or use a supported third-party app such as WhatsApp or Signal. You then review the text and send it as you normally would.